A help channel owner who wants a weekly view of what people asked for can have Claude post one in summary form. Requests that never mentioned @Claude are counted in it along with those that did. Whoever sets this up should state a time together with their own time zone. In Claude Tag, Anthropic's product for working with Claude in a channel, this recurring post is set up as a routine.